A support engineer left a load test running through mcpdo while a colleague restarted the staging server. She returns to a short summary with several abort errors and needs to decide whether the tool under test is broken.

When the connection drops, an `mcpdo tools/call --load` run ends early with a summary of what completed, marked like this:

```json
"stoppedEarly": { "reason": "connection_lost" }
```

Calls that were in flight at that moment count as `errors`, and they appear under `errorMessages` as `AbortError: load run stopped: <detail>`. Those entries reflect the dropped connection. Her next mcpdo command revives the connection as usual.

A different reason signals a different problem. If the connection stays up while the server keeps failing calls, the run stops with `consecutive_errors`, the same as in the MCP Inspector CLI.